**My batch request has no `custom_id`, but I set `customId`**

*I've written plenty of PHP clients, and `customId` is the normal camelCase form of `custom_id`. Why does my Claude Message Batch request end up without one?*

The lowercase `d` causes it. The Claude API PHP SDK sends a `customId` key exactly as you typed it, so the outgoing request carries `customId` and lacks `custom_id`, the field that identifies a request within the batch. The spellings that work are `customID`, with both final letters capitalized, and `custom_id`.

```php
// Wrong: the request has no custom_id
['customId' => 'req-1', 'params' => [...]]

// Right
['customID' => 'req-1', 'params' => [...]]
```

Search the code that builds the `requests:` array for `$client->messages->batches->create()` and rename the key there.